**From HTTP status to class name: Claude API in Python or TypeScript**

When the Claude API answers 400, Python and TypeScript code receives `BadRequestError`. A 401 arrives as `AuthenticationError`, a 403 as `PermissionDeniedError`, and a 404 as `NotFoundError`. Status 422 produces `UnprocessableEntityError`, while 429 produces `RateLimitError`. Any status of 500 or higher becomes `InternalServerError`. A network failure has its own class, `APIConnectionError`. Python developers reach these classes through lowercase `anthropic.`, and TypeScript developers through capitalized `Anthropic.`.